A web developer's newsletter-drafting backend crashes whenever Claude Code quits partway through a job. She has been hunting for an error type to import and test against.

The TypeScript Claude Agent SDK has no error class for this. It surfaces a nonzero exit of the Claude Code CLI as a plain `Error` that rejects the `for await` loop over `query()`'s messages, with text such as `Claude Code process exited with code 1. stderr: <tail of the CLI's stderr>`. The way to handle it is to wrap the loop in `try`/`catch` and match on the message:

```typescript
try {
  for await (const message of query(/* your arguments */)) {
    // handle message
  }
} catch (error) {
  if (error instanceof Error &&
      error.message.includes("Claude Code process exited with code")) {
    console.error(error.message);
  } else {
    throw error;
  }
}
```

If the CLI reported an error result before exiting, the message is `Claude Code returned an error result: <the CLI's own error report>` instead.